To take the difference between two dates in Databricks SQL, put the end date before the start date: `DATEDIFF(end_date, start_date)`. Shifting a date forward is written `DATE_ADD(date_column, 7)`, and adding a month is written `ADD_MONTHS(date_column, 1)`. Today's date comes from `CURRENT_DATE()`, while `CURRENT_TIMESTAMP()` supplies the current date and time. These forms appear in the Databricks SQL reference of `sql-queries`, a skill in the data plugin that Anthropic keeps in its knowledge-work-plugins GitHub repository.